When a Claude Desktop configuration has `*` in `allowedEgressHosts` and no `allowedWorkspaceFolders`, it requests no sandbox, so Code sessions over SSH have none to require. Leaving `allowedEgressHosts` unset also isn't enough to turn the sandbox on where the local configuration file is a device's only configuration. In these setups sessions start even though `sshHostSandboxUnavailable` is `refuse`. Before editing either key to close the gap, check its effects, since both apply to much more than SSH.